Equipping an agent with the Claude Managed Agents toolset from Go means adding one entry to the `Tools` slice passed to `client.Beta.Agents.New`. That entry has room for two layers of settings: a default, such as the permission policy, and a list of per-tool configurations. They are named `DefaultConfig` and `Configs`, and both belong to the struct assigned to the `OfAgentToolset20260401` variant. The `auto` policy shown here needs Go SDK 1.72.0 or later.

```go
Tools: []anthropic.BetaAgentNewParamsToolUnion{{
    OfAgentToolset20260401: &anthropic.BetaManagedAgentsAgentToolset20260401Params{
        DefaultConfig: anthropic.BetaManagedAgentsAgentToolsetDefaultConfigParams{
            PermissionPolicy: anthropic.BetaManagedAgentsAgentToolsetDefaultConfigParamsPermissionPolicyUnion{
                OfAuto: &anthropic.BetaManagedAgentsAutoPolicyParam{},
            },
        },
        Configs: perTool, // []anthropic.BetaManagedAgentsAgentToolConfigParamsUnion
    },
}},
```